**Sessions as stateful resources**

Sessions in Claude Managed Agents (beta) are stateful: Anthropic's servers hold a session's history until you delete the session. Managed Agents is therefore not eligible for zero data retention (ZDR), with self-hosted Managed Agents under Legacy ZDR as the sole exception. The stored history is limited by the API keys for the workspace, by the Developer and Admin roles in the Claude Console, and by session deletion.